**Q: I've been building on LLMs for a while, and prototyping is easier than ever. So what problem does Anthropic think a startup program solves?**

Anthropic's argument is that easy prototyping creates its own difficulty. In its October 6, 2026 announcement about Claude Startups, its program for founders building companies on Claude, Anthropic said that when anyone can build quickly, it is harder to know what will set a product apart, especially as the models underneath keep improving. Founders also have to cover the costs of getting started, and the right tools are hard to find and set up quickly. Anthropic's proposed remedy is a close partnership: time with the people building the models can help founders learn where the models are heading, decide where to differentiate, and work through these challenges early. Anthropic gives this as the reason it created the program.